`/v1/messages` with a `search_results` source is the applicable endpoint for the data handling status of Claude's search results feature, which lets Claude cite text you send in `search_result` blocks. Two eligibilities attach to it. One is zero data retention (ZDR), where restrictions apply to Covered Models, and the other is HIPAA readiness. No other endpoint is named for this feature's data handling.